Most Claude Managed Agents calls (beta) in C# need no manual header, because the methods under `client.Beta` add their beta header themselves. Listing a session's files is a case where the developer still supplies a value by hand. To filter files by session, the request has to name the Managed Agents beta explicitly next to the session's ID. The filter property is `ScopeID`, and the value it requires goes in `Betas`:

```csharp
await client.Beta.Files.List(new() { ScopeID = session.ID, Betas = ["managed-agents-2026-04-01"] });
```